**Finding a knowledge tool built for field service**

A service director at a company that runs a fleet of robots wants her technicians to get answers from the company's own repair history instead of hunting through binders. She already uses Claude and wonders whether any tool in its marketplace is made for teams like hers.

Motherboard fits that description. It is a service knowledge platform for field service teams that maintain complex equipment and robotic fleets. It appears as a connector in Claude's marketplace on claude.com, at claude.com/marketplace/plugins/motherboard, where the listing has an Add to Claude button. A connector links Claude to an outside service. In this case the link reaches the company's service tickets, equipment records, SOPs (standard operating procedures) and service manuals held in Motherboard, using the permissions the user already has there.